Exposed passwords, tokens, keys and secrets, grouped together as credential exposure, are placed ahead of every other issue when one of BigID's skills for Claude triages BigID DSPM security cases. Questions about security posture or about DSPM cases are what it is meant to handle. The BigID plugin's Claude marketplace page names this skill `bigid-security-posture`.